**If a chat definitely has a tag, does 100% of its cost land under that tag value?**

Not always. A tagged chat or session can still feed the rows where `tags.claude_apps`, the chat and session tag dimension, is `null` in the Usage and Cost Analytics API (beta, header `analytics-usage-cost-2026-08-24`).

First, some usage arrives with no value because the app didn't send the tag along with it. Second, claude.ai Research runs are affected: a portion of every run's cost is reported without a value, even when the chat carries a tag. Both cases are expected, and making the tag required doesn't prevent them.